Elena, an operations manager, copies paragraphs out of a policy draft in Google Docs, pastes them into a chat, and pastes the rewrites back. She has heard of three Claude tools that involve Google and can't tell which one ends this routine.

Claude for Google Workspace is the fit. In beta for Pro, Max, Ultra, Team, and Enterprise plans, it puts Claude in a sidebar inside a specific Docs, Sheets, or Slides file and lets it edit that file directly. The other two do different jobs. Claude in Chrome works across web pages in the browser. The Google Workspace connectors let Claude search Drive, Gmail, and Calendar while she chats at claude.ai. For in-place rewrites, Elena installs Claude from the Google Workspace Marketplace and opens it with Extensions > Claude > "Open Claude".